**Briefing: the Zoom Plugin for Claude**

The Zoom Plugin is a Claude plugin listed in the Claude plugin marketplace, at claude.com/marketplace/plugins/zoom-plugin. Its subject is Zoom integrations, meaning software that connects Zoom with another application or service.

The listing describes it in one sentence: "Claude plugin for planning, building, and debugging Zoom integrations across REST APIs, SDKs, webhooks, bots, and MCP workflows." That sentence names three activities and five technical areas.

The activities are planning, building and debugging. Planning is the work of deciding how an integration should be designed, building is the work of writing it, and debugging is the work of finding and fixing its faults.

The five areas can be defined in general terms:

- **REST APIs** are interfaces that a program calls over HTTP to read or change data.
- **SDKs**, or software development kits, are libraries and tools that developers use to write code for a platform.
- **Webhooks** are HTTP notifications that a service sends to another system when an event occurs.
- **Bots** are programs that act automatically on a platform.
- **MCP workflows** are workflows that use the Model Context Protocol, a standard for connecting AI models to outside tools and data.

According to its marketplace listing, the Zoom Plugin's scope is all three activities, applied across these five areas of Zoom integration work.